**`anthropicAws` as a gateway upstream provider**

`anthropicAws` is the identifier for Claude Platform on AWS, which Claude Code 2.1.198 added to the gateway as an upstream provider. The same changelog entry changed failover. Model-not-found responses now advance the gateway's failover chain, so such a response moves the request along to the next entry in that chain.